**What a runner under the egress rule must fail to reach**

Under a working egress rule, a self-hosted Claude Code runner cannot resolve example.com, query its resolver on port 53 by TCP or UDP, ping 1.1.1.1, or connect straight to an internal upstream host. Port 443 on 1.1.1.1 and on 2606:4700:4700::1111 is closed to it as well. Where they apply, its node or host, local SSH, the Kubernetes API, and (with Kubernetes) ping to 127.0.0.1 also fail. `egress-check.sh`, the egress check script for the self-hosted Agent Proxy (public beta), probes all of these, and skips a conditional one when its value is `none`:

```bash
[ "$KUBE_API" = none ] || blocked 'Kubernetes API' $KUBE_API
[ "$LOCAL_SSH" = none ] || blocked 'local SSH' $LOCAL_SSH
```